A task that needs data, configuration and code together can receive all three in a single Claude Managed Agents (beta) session, as long as the session holds no more than 500 files. Every file becomes a separate dictionary in the `resources` array (`Resources` in C# and Go) supplied at session creation. In Python:

```python
resources = [
    {"type": "file", "file_id": "file_abc123", "mount_path": "/data.csv"},
    {"type": "file", "file_id": "file_def456", "mount_path": "/config.json"},
    {"type": "file", "file_id": "file_ghi789", "mount_path": "/src/main.py"},
]
```